**A suggested reason for low client adoption of MCP sampling**

Sampling arrived in the November 2024 Model Context Protocol (MCP) spec, yet client adoption was still described as low in a proposal created on 2025-09-30. One possible contributor, alongside the other precautions that sampling needs, was the unclear definition of context inclusion, controlled by `includeContext` in `sampling/createMessage`. That vagueness made a full implementation hard to build. The link to adoption was offered as a possibility, not a proven cause, in SEP-1577, "Sampling With Tools".